The invoice-chase skill in Anthropic's Small Business plugin has one subject line template for each of the three tones of its overdue-invoice reminder emails:

- Gentle: `Quick reminder: Invoice #[N] for $[amount]`
- Neutral: `Following up: Invoice #[N] — $[amount] past due`
- Firm: `Past due notice: Invoice #[N] — $[amount] ([X] days overdue)`

All three carry the invoice number and the amount. Only the Firm template adds the number of days overdue.